**`code_execution_tool_result_error`**

`code_execution_tool_result_error` is the error shape of the `content` field in a `code_execution_tool_result` block, which the Claude Messages API uses to report on the code execution tool. Its `error_code` field takes one of four values: `invalid_tool_input`, `unavailable`, `too_many_requests`, or `execution_time_exceeded`.

```json
{
  "type": "code_execution_tool_result_error",
  "error_code": "execution_time_exceeded"
}
```